# Case study: an agent that works only through MCP tools

Consider an agent on self-hosted Claude Managed Agents that sorts a large issue backlog. All of its tools come from one MCP server inside the team's network.

**Day one: the tools are absent.** The session runs, but the agent has no MCP tools, because a session carries on without the tools of an MCP server that it can't reach. The team finds that their Managed Agents server isn't allowed to reach a private address. They correct that and send the session a message, since the server retries most failed connections on each turn. Some failures are never retried, so a new session is the next step if the tools stay missing. Had the failure been a `401` error, the new session would also need a vault holding the MCP server's credential.

**Day two: a long turn stops.** The turn ends with `tool_use_limit_reached_error`. The primary thread produced 500 tool-calling replies in a row with no answer between them from a client or a worker (the process that runs tools such as `bash`). An agent that calls only MCP tools fits that pattern, and the limit can't be changed. A `user.message` continues the session.

**Day three: the same error with different text.** This time the message begins with `This turn stopped because 5 model responses`, which means that replies ran out of room during a tool call. The team sends a `user.message` that asks for the work in smaller pieces.

**Day four: automation.** The team makes its client send the continuing `user.message` by itself. It sets a session budget at the same time, because a session that's continued automatically without one can spend an unlimited amount.